A desktop app that Tomasz maintains sometimes sends the agent a control request that takes a long time. He shows a generic spinner driven by a timer, so users can't tell whether anything has begun.

The TypeScript Agent SDK can replace that timer with real information. `SDKControlRequestProgressMessage` reports progress on a long-running control request that your client sent. It arrives with `type: "system"`, which other messages share, so identify it by `subtype: "control_request_progress"`. Its `request_id` matches it to the request it describes, and its `status` is either `"started"` or `"api_retry"`.

```typescript
if (message.type === "system" && message.subtype === "control_request_progress") {
  console.log(message.request_id, message.status);
}
```

Tomasz can label the spinner for the matching request as started or retrying. The message requires Agent SDK v0.3.203 or later.